**Decision guide: component choices in a Claude 3-era RAG pipeline**

A retrieval augmented generation (RAG) system retrieves passages from a knowledge base and gives them to Claude as material for an answer. The evaluation recorded in the Claude Cookbook RAG guide (published July 2, 2024) touched on three choices that shape such a system. The named models and figures describe that period.

**Which Claude model generates the answer?** The guidance was to begin with the use case and pick a model whose speed and output quality are in the right balance for it. Latency means how long a response takes to arrive. Where a quick reply carried more weight, Claude 3 Haiku was the natural candidate, since it was identified as the Claude model with the fastest comparative latency. One generated answer in the run offered Claude 3 Haiku as its example of this trade-off.

**How much retrieved text can the model use?** The size of the model's context window sets that amount directly. A larger window lets the model make better use of retrieved information, which improves performance. A generated answer also raised computational resources and latency as practical considerations, and the judge, Claude 3.5 Sonnet, found no conflict between those points and the reference.

**Which embedding model supports retrieval?** The guide's basic pipeline pairs an in-memory vector database with embeddings from Voyage AI. For one evaluation question, the reference answer recommended voyage-code-2. Voyage AI put that model's performance at 17% above the alternatives, so the figure is the vendor's own claim. The same answer credited voyage-code-2 with state-of-the-art results on general-purpose corpora.